A handoff contract in the Claude for Manufacturing plugin is a separate file that defines the shape one skill emits and another consumes. The plugin's contracts README, in anthropics/claude-plugins-official, says a new one is needed whenever a skill's structured output becomes another skill's declared input. The instruction on timing is short: "Write it before either side." The contract comes first, ahead of both the producing skill and the consuming skill.